**Q: Our plant manager glanced at the Quality Register from Claude for Manufacturing and saw "3 open." So we only have three open nonconformances in the whole plant?**

Not necessarily. The register covers only nonconformance reports (NCRs) run through the plugin, and the `ncr-writeup` skill puts a banner on it to say so: "Tracks NCRs run through this plugin since [date]. Not your full quality library." The banner exists because a manager reading "3 open" would otherwise assume that number is everything.

The register is also not a system of record and not an approval gate. Each row carries the NCR's own approval state, the register holds each NCR by reference rather than the document itself, and nothing in it reaches a customer.